The `model` value used for token counting should be the new ID when planning a move to Claude Haiku 5.5:

```json
"model": "claude-haiku-5-5"
```

Counts taken on Claude Haiku 4.5 shouldn't be carried over, since both token counting results and the `usage` fields of Messages API responses are higher on Claude Haiku 5.5 for identical text. After recounting, cost estimates are recomputed from the new counts and from Claude Haiku 5.5's prices, including its higher prices for long prompts.